**Q: Surely "No" under "HIPAA eligible" just means the feature is switched off for HIPAA-ready organizations?**

That reading is mistaken. In Anthropic's feature eligibility tables, "No" says that the Claude API feature isn't eligible under that arrangement. It makes no promise that the feature is disabled.

With HIPAA readiness enabled, keeping protected health information (PHI) out of features marked "No" for HIPAA is your job. The API may refuse an ineligible feature with a `400` `invalid_request_error` whose message names what it refused, but you shouldn't rely on that unless the table's Details column says otherwise. The browser use tool is one example: it's marked "No" for HIPAA, and requests that include it are not blocked.